An approving console, an analysis delegate and a scheduled digest each belong to a different part of the merchant agent's code. The console comes with the Agent SDK version, `merchant-agent-sdk` (imported as `merchant_agent_sdk`). The delegate sits with `MerchantAgent` on the Messages API in `merchant-agent-runtime` (`merchant_agent_runtime`). The digest is in `merchant-agent/managed-agents/` for Managed Agents, along with a manifest and the merchant MCP server. Change guardrails, gates, executor, types, prompt, tool contracts and `MerchantBackend` are in `merchant-agent-core` (`merchant_agent`). All four parts are in the anthropics/commerce-agents repository.